**Q: Hi! My customer approved our app, so I figured payment was sorted, but their Claude API requests come back with `user_profile_not_billable`. Doesn't approval guarantee they can be charged?**

It doesn't. In Linked billing, a Claude Platform OAuth beta, approval creates a connection between the customer's Claude organization and one of your user profiles, but the organization still has to be billable. The refusal code `user_profile_not_billable` can mean that it isn't, for example because the organization has no billing set up.

That is one possible meaning of the code, so start by asking the customer whether the organization they selected has billing in place. On `/v1/messages` you'll find the code in `error.details.error_code`, and the refused request isn't billed to you instead.